Running a Python program in Claude's sandbox takes two kinds of action: putting the code in a file, then executing that file from a shell. Claude can repeat and mix these within one Claude API request, for instance writing a script, running it, editing a function and running it again. The writing and editing come from the file operations sub-tool, and the execution comes from Bash commands against the container's pre-installed Python. The code execution tool provides both automatically.